A coding specialist at a commercial insurer notices that diagnosis codes have a dedicated lookup service while procedure codes have none, and asks whether procedure codes simply go unchecked. They are checked. In Anthropic's Prior Authorization Review skill, the Intake & Assessment subskill requires validation of CPT/HCPCS codes, the codes for the requested service, "even though no MCP exists" for them. Because no MCP connector is available, Claude uses WebFetch instead, checking each code against the CMS Fee Schedule in Step 2b. The primary resource is the Physician Fee Schedule at https://www.cms.gov/medicare/physician-fee-schedule/search. This work is sequential, one code after another, unlike the NPI, ICD-10 and Coverage connector calls, which run concurrently in Step 2. Skipping CPT/HCPCS validation appears among the subskill's common mistakes to avoid.